A startup's head of finance once presented a bar chart whose label showed the new quarter's revenue while the bar stayed at the old height. An investor noticed the mismatch. For the next update he wants the picture to agree with the numbers.

The deck-refresh skill, in the pitch-agent plugin of Anthropic's anthropics/financial-services repository, tells Claude to update a chart's underlying series values, the numbers that determine how tall a bar is or where a line runs, so that the bars or lines actually move. Its reasoning is blunt: "Editing just the label without the data leaves a chart that lies."

In the PowerPoint add-in, Claude edits the chart series directly in the live deck. In chat, it regenerates the affected slide with the new value in place and writes it back to the uploaded file. The same standard for chart data applies in both environments.